Backtesting a Hyperliquid perpetual futures strategy from Claude, meaning testing it on real Hyperliquid history with fees and slippage, is covered by a group of five tools in one marketplace plugin. In alphabetical order they are `keel_backtest_compare`, `keel_backtest_positions`, `keel_backtest_run`, `keel_backtest_summarize` and `keel_backtest_watch`. The shared `keel_` prefix reflects the plugin that provides them, Keel, which names all five in its Claude marketplace listing.